A service deployed to the Claude API, Microsoft Foundry and Google Cloud can keep one configuration value for Claude Haiku 5.5. The same string also works on Claude Platform on AWS, and it covers both the Anthropic managed and the Google managed versions of Claude Models on Google Cloud. There is no dated variant to pin and no alias to choose between. Outside Amazon Bedrock, the value is `claude-haiku-5-5`.